"The list saved, so why can my home connection still get through?" asks a developer at a meal-kit company. She has just written her company's office ranges to Claude Platform from a script and is now hunting for a request field that starts the blocking.

No such field exists. The IP allowlist endpoints of the Claude Admin API (beta) read and replace the list of permitted ranges, but they can't turn the allowlist on or off. Someone who manages the allowlist, such as an admin or owner, does that on the settings page in the Claude Console or claude.ai.

Her script can still see the current state. The response to `GET /v1/organizations/ip_allowlist` includes `enforcement`, which is `{ "type": "disabled" }` while the allowlist is off. Once an admin or owner turns it on in settings, `enforcement.type` reads `enabled`.